Plotting failures on a timeline gave a developer of a solar-panel quoting bot his clue. Every flagged chat that refuses to load was sent before the afternoon his team switched on new storage for the workspace, and some return 404 while others return 503.

A message sent before a workspace started using its safety data bucket may be unreadable through the Safety Cases API. On Claude Platform on AWS or Claude Models on Google Cloud (Anthropic managed), it is a possible cause of a lasting 404. On Claude Platform on AWS, where this bot runs, such a message can also keep returning 503. He should still check the limits on message reads and retry later, since a 404 on some reads can be temporary. For messages that stay unreadable, he looks for a Transcript if the workspace has a Case bucket, or uses his own logs.